**Unlinking a GitHub account in Claude Code on the web**

Unlinking a GitHub account in Claude Code on the web had its effect on scheduled tasks narrowed in version 2.1.334, released on December 1, 2026. It stopped turning off the scheduled tasks that members own on that account's repositories. One exception remained: tasks that run under Claude's agent identity are still turned off by the unlink.